**Q: CDK tests in riv2025-long-horizon-coding-agent-demo: which folder, which library, checking what?**

`BUILD_PLAN_TEMPLATE.md` in `anthropics/riv2025-long-horizon-coding-agent-demo`, the template for a new project's `BUILD_PLAN.md`, answers this under `cdk_testing`. Tests go in `infrastructure/test/` and use `aws-cdk-lib/assertions`. The plan's author describes what those tests should verify, and the template lists three kinds of check. One is resource counts, with the example "stack creates 1 HTTP API, 5 Lambda functions". Another is resource properties, with the example "Lambda runtime is nodejs20.x". The last is IAM policy assertions. The counts and the runtime in those quotations are the template's illustrations of what to write, and each plan supplies its own.